Message threads, a beta feature of the Claude Messages API that keeps a conversation on the server briefly, shrink requests and keep time to first token lower and steadier while a conversation gets longer. The gain comes from avoided repetition. A request without a thread uploads the complete conversation each turn, and the API must validate and tokenize all of it again. With a thread, most of that processing applies to the new turn alone. Long agent loops benefit the most.